A data team reports that Claude can no longer reach their reporting service from Slack. Two people could have altered the credential: the organization's Owner or the analyst who looks after that channel's setup. Ahmed, who is debugging it, needs to know which.

The analyst is a channel manager in Claude Tag, a person allowed to configure assigned Slack channels, including credentials in a bundle created for the channel. The organization's audit log, read through the Compliance API, records each credential that a channel manager creates, updates, rotates, or deletes. An entry includes the Slack workspace and channel the credential was for and the roles that granted the permission, which lets Ahmed tell a channel manager's change from an Owner's.

Secrets are never included, so the log won't give him the old value. The Claude Tag **Activity** page doesn't list these events.